# Following the audio path: how Claude Code dictation errors locate a fault

Voice dictation in Claude Code streams microphone audio to a transcription service on Anthropic's servers. The audio passes through several stages, and the error text shows where it stopped.

**Permission.** `Microphone access is denied` is solved in system settings. On macOS, enable the terminal app under System Settings → Privacy & Security → Microphone. On Windows, turn on microphone access for desktop apps under Settings → Privacy & security → Microphone. Run `/voice` again afterward.

**Recorder and device.** On Linux, `Voice mode needs SoX to record` calls for installing SoX with the command in the message, such as `sudo apt-get install sox`. `Voice mode needs a microphone, and SoX couldn't open one` means SoX is installed on a host with no capture device, such as a container or headless server, so Claude Code has to run where a microphone exists.

**Signal.** `No audio detected from microphone` means the recording began and captured silence. Check that the right device is the system default and that its level isn't muted or near zero (Windows: Settings → System → Sound → Input; macOS: System Settings → Sound → Input).

**Network.** `Voice connection failed` means the recording never reached the service, so check the network and retry. Before v2.1.200, a silent microphone could also report a connection failure. Behind a proxy, `Dictation error: Couldn’t connect to the speech service` or `Dictation error: WebSocket error:` is a cue to look for a certificate error like `unable to get local issuer certificate`, the case of a TLS-inspecting proxy.

**Recognition.** `No speech detected` means audio arrived but yielded no words. Move closer to the microphone, cut background noise, and make sure the dictation language is the one being spoken.